**Q: If my MCP app server has to cut rows to stay under its size limit, am I right that it should tell the widget it did so?**

Yes. The payload-budgeting reference of the `build-mcp-app` skill, part of the mcp-server-dev plugin, says to include `{ truncated: N }` in the payload whenever rows are truncated, so that the widget (the interactive UI rendered inline in chat) can label the data as truncated. Cutting rows is the last resort in that reference's order. The server caps its payload at about 130KB, ships full rows if they fit, and next prunes columns to those the rendering spec references. Only when that still doesn't fit does it drop rows and add the marker.